Splitting routes across tunnels is one way to get a Claude Enterprise MCP tunnel back under its route limit. Deleting routes works as well, and your Anthropic account team is the contact for questions about the limit itself. You'll know that the tunnel has gone over when its tunnel client writes `exceeds limit 100` to the log.